# Worked example: three claims and one very large ledger

The Claude Cookbook's cost optimization guide, published August 9, 2026, ran an insurance agent on the Claude API through three claims in one conversation, using the Python SDK and Opus as its default model. Early in the first claim, a tool returned a ledger of roughly 135K tokens. With prompt caching on and no context management, the ledger stayed in the window to the end and the run cost $1.7945.

The same queue was then run twice more. Each set of arguments below was passed to `client.beta.messages.create`.

**Tool use clearing**, which removes older tool results, was set to fire at 150,000 input tokens and to keep one tool use:

```python
betas=["context-management-2025-06-27"],
context_management={"edits": [{
    "type": "clear_tool_uses_20250919",
    "trigger": {"type": "input_tokens", "value": 150_000},
    "keep": {"type": "tool_uses", "value": 1},
}]},
cache_control={"type": "ephemeral"},
```

**Server-side compaction** was left at its default 150K trigger and needed a second beta flag:

```python
betas=["context-management-2025-06-27", "compact-2026-01-12"],
context_management={"edits": [{"type": "compact_20260112"}]},
cache_control={"type": "ephemeral"},
```

| Run | Total cost | Saving against unmanaged |
|---|---|---|
| Unmanaged | $1.7945 | none |
| Tool use clearing | $1.5722 | 12% |
| Compaction | $1.5114 | 16% |

In both managed runs the ledger remained in context for several turns. The edit fired on the sixth turn, during the second claim, and the context fell from about 150K tokens to about 15K.

The firing rule is shared: accumulated results have to push the history over the trigger. The outcomes are not the same, though. Clearing discards the older results, while compaction summarizes the older turns, which leaves the model a condensed record of the claims it has already decided.